Every morning Fatima pastes the same note into Claude Code: how to run the tests, which naming style her mobile team follows, and which folder holds generated code that nobody edits.

That note belongs in `CLAUDE.md`, a markdown file that Claude Code reads automatically at the start of every session. It holds a project's conventions, commands and constraints so that they don't have to be repeated, and it can live in the project root, the home directory or a subfolder.

Fatima doesn't have to begin from an empty file. Running `/init` has Claude explore the codebase and generate a starter `CLAUDE.md`. Afterwards, `/memory` lets her view or edit the `CLAUDE.md` files in scope, which is where she adds the rules from her pasted note.